L'Oréal's accuracy on conversational analytics applications, where employees ask data questions in natural language, rose with Claude from the 90% reached with previous GenAI approaches. The Claude case study on L'Oréal gives the new figure in two forms: 99.9% in its summary and 99% in its outcome section. It says that the improvement was building trust and confidence among employees to adopt these capabilities at scale.